A kiosk vendor's programmer is starting a Windows app from an empty project. Visitors in a lobby will use it to join a Zoom call with a receptionist, and he needs to know which objects must exist before anything else.

The Zoom plugin's architecture guide, in Anthropic's knowledge-work-plugins repository, names two top-level singleton services in the Zoom Windows Meeting SDK. Both are created with global functions that take the address of a pointer.

```cpp
IAuthService* authService;
CreateAuthService(&authService);

IMeetingService* meetingService;
CreateMeetingService(&meetingService);
```

`IAuthService` is the authentication service, covering JWT and user login. `IMeetingService` is the meeting service, used to join meetings, leave them and access features. The second one matters for all later work, because feature controllers such as audio or chat are obtained from it with getters like `GetMeetingAudioController()`.